Claude Code had what Anthropic's Matillion case study called a multiplier effect on the development team at Matillion, a data integration company. Junior developers handled tasks that would previously have gone to seniors. Senior developers, in turn, tackled work that only veteran technical leads could manage before, so both groups took on work formerly reserved for the level above them.